# Anatomy of a Command Hook Script

A command hook in a Claude Code plugin runs a shell command, often a bash script. The example scripts in the plugin-dev toolkit's hook migration guide (anthropics/claude-plugins-official) share a common shape with four parts.

**Read.** The hook input arrives on stdin and is captured with `input=$(cat)`.

**Extract.** The jq tool picks out the field to test. Bash calls use the first line below and Write calls use the second:

```bash
command=$(echo "$input" | jq -r '.tool_input.command')
file_path=$(echo "$input" | jq -r '.tool_input.file_path')
```

**Test.** The guide shows several kinds of test that suit a command hook. A deterministic one measures the file with `stat -f%z "$file_path" 2>/dev/null || stat -c%s "$file_path" 2>/dev/null` and compares the result against 10000000. A very fast one matches the Bash command against the regex `^(ls|pwd|echo)$`. An integration test runs `security-scanner "$file_path"` and checks whether the exit status is nonzero.

**Respond.** To reject an operation, a script writes to stderr and runs `exit 2`. The text may be a plain message or a JSON object:

```bash
echo '{"decision": "deny", "reason": "Path traversal detected"}' >&2
exit 2
```

Each test leads to its own response, as the table shows.

| Test | Trigger | Response |
|---|---|---|
| File size | Size exceeds 10000000 | Deny with reason "File too large", `exit 2` |
| Security scanner | Nonzero exit status | Scan result printed to stderr, `exit 2` |
| Regex on command | Matches `^(ls\|pwd\|echo)$` | `exit 0`, treated as safe commands |